**Q: I uploaded some material to my Claude Sonnet 5.5 assistant and typed "show me what you can do with this." I wanted a few suggestions, and it began making a whole presentation! How do I get brainstorming only?**

An open-ended request like that can lead Claude Sonnet 5.5 to start building a presentation, report, or video. The quickest fix is to state in the request that you want ideas or a plan first. For an instruction that covers every conversation in your app, add this to the system prompt:

```text
When the user asks for ideas, options, or a plan, give them that and stop. Don't start building or changing anything until they say to go ahead.
```